**Adding a new certificate to a tunnel**

Late in a setup session, an infrastructure engineer named Oluwaseun has a tunnel's identifier in hand and needs to put a new certificate on that tunnel. He is unsure which method and path to call.

In Anthropic's Tunnels API, the operation is Create Tunnel Certificate. It is a `POST` to the tunnel's certificates collection, with the tunnel's identifier filling the `{tunnel_id}` slot. The request must carry the beta header:

```
POST /v1/tunnels/{tunnel_id}/certificates
anthropic-beta: mcp-tunnels-2026-06-22
```

The method matters, because the same path with `GET` lists the tunnel's certificates instead of creating one. Oluwaseun checks that his request uses `POST`.

He also keeps in mind that the Tunnels API is in research preview and may change without a deprecation period. It supersedes the Admin API endpoints at `/v1/organizations/tunnels`, which stay available during a migration window.